**Who sends the demand letter**

Delivering a demand letter to the counterparty is the user's job when the letter is prepared with the litigation-legal plugin from Anthropic's claude-for-legal repository. Claude's part is limited to drafting: it shows the text in chat for review and writes the approved letter to a .docx file. The skill that sets this limit is `/demand-draft`, which only drafts demand letters and never sends them.